**I've been reading through state for the Anthropic Terraform provider, and it looks as if the `id` on `anthropic_workspace_member` is simply the user's ID instead of some separate membership identifier. Am I reading that correctly?**

You are. The `anthropic_workspace_member` resource in the Anthropic Terraform provider (public beta) has a single read-only attribute, `id`, which is a string documented as the ID of the User. That is the same description given to the required `user_id` argument.

Because `id` is read-only, you don't set it in your configuration. The values you supply are the three required arguments, `user_id`, `workspace_id` and `workspace_role`, and `id` is the one attribute that you can only read.